`product`, `rbac_group_id`, `rbac_group_name` and `user_id` are the grouping fields that a row from the Claude API's Get Skill Usage endpoint can carry. `product`, `rbac_group_id` and `user_id` are present only when the request grouped by that dimension through the `group_by[]` query parameter, for example:

```
group_by[]=user_id
```

`rbac_group_name` accompanies `rbac_group_id` when name resolution is available, and it is null if the group was deleted or its name could not be resolved. The endpoint is limited to Claude Enterprise organizations and API keys with the `read:analytics` scope.